**Tracing built-in and MCP tool calls in a Managed Agents session**

To log which tools an agent called and what came back, a Claude Managed Agents client watches two pairs of events. Calls to the built-in toolset, `agent_toolset_20260401`, show up as `agent.tool_use`, with output in `agent.tool_result`. Calls to MCP tools show up as `agent.mcp_tool_use`, with output in `agent.mcp_tool_result`. The permission verdict on a call, one of `allow`, `ask` or `deny`, sits in the `evaluated_permission` field of either tool-use event. An `evaluation` field is usually present beside it, though not always.